Which costs more in a Claude app: several paragraphs of cached prompt text that change nothing, or one sentence that prompts another tool call? Measurement points to the sentence. In one breakdown of per-case cost, one additional tool round raised the cost by about a third, whereas inert text added almost nothing as long as it was cached. That exemption does not extend to uncached text. The working rule for an eval-driven search for lower cost is that prompt cost follows the extra actions a prompt triggers, and word count is the wrong thing to track.